The `/agents` command is the easiest way to create a custom subagent in Claude Code, according to Anthropic's April 2026 guide. It walks through setup interactively and can generate a first draft from a description. A custom subagent is a reusable specialist defined in a markdown file, and that file can also be written by hand instead of through the command.